**Decision guide: does the Resolume Wire MCP Server fit your setup?**

The Claude marketplace on claude.com lists a plugin named Resolume Wire MCP Server, which its page presents as Resolume's official MCP server. An MCP server here means the piece of software through which an AI assistant controls an application, and in this case the application is Resolume Wire. Three questions, each drawn from the claims on the plugin's listing, help decide whether it applies to you.

1. **Which version of Resolume Wire do you run?** The listing requires version 7.26 or later. Someone on 7.26 itself meets the requirement, and so does someone on a newer release. A person running an earlier version does not meet it and would need to move to at least 7.26 first.

2. **Is your task about patches?** The stated use is to "build and manage your node-based patches through natural language." A node-based patch is a patch assembled from nodes. Creating one and managing one you already have both fall within that description.

3. **Do you want to direct Wire in words?** Natural language is the means of control that the plugin offers. You express an instruction to an AI assistant, and the server, by the listing's account, lets that assistant control Wire in real time.

If your Wire version is 7.26 or newer and you want an assistant to build or manage patches from natural-language instructions, the plugin matches your case as described. The "Add to Claude" link on its marketplace page opens in a new tab.